Whether a Model Context Protocol (MCP) version sends metadata with each request or demands a handshake decides how the 2026-07-28 stdio transport classifies it for backward compatibility. A version that requires the `initialize` handshake is called legacy. Versions that rely on per-request metadata are called modern. The `server/discover` probe sorts a stdio server into one of these two groups.